**How do I switch off thinking on Claude Opus 5.5?**

*Some of my prompts are trivial and I don't want the model reasoning first. Where's the off switch on the Claude API?*

Claude Opus 5.5 has no off switch for thinking. It uses adaptive thinking, in which the model decides how much to think, and on this model that mode is always on and can't be disabled.

What you can control is depth. The effort parameter steers how much thinking Claude Opus 5.5 does, so that's the setting to adjust for your simple prompts. If you leave it unset on the Claude API, Claude Opus 5.5 runs at its default effort, `medium`.